Omar scores his team's Claude Code plugin every morning with `claude plugin eval`, the command that runs a plugin against test cases and grades the results. Today it answers "plugin eval is currently unavailable". He suspects a broken setting and is about to go through his configuration files.

That search won't help. The message means that Anthropic has switched the command off server-side, and nothing on his machine turns it back on. His plugin and test cases aren't the cause. The recommended steps are to update Claude Code and then try again later in a fresh session:

```bash
claude update
```

The wording matters when diagnosing this. A different message, "plugin eval is currently in early access", means that the local Claude Code build predates general availability of the command. The "unavailable" message that Omar sees comes from a server-side switch.